Your code searches `primes.py` for the line Claude asked to change and finds no such text. The right response is an error report that says nothing matched and invites another attempt, for instance "Error: No match found for replacement. Please check your text and try again."

```json
{
  "role": "user",
  "content": [
    {
      "type": "tool_result",
      "tool_use_id": "toolu_01A09q90qw90lq917835lq9",
      "content": "Error: No match found for replacement. Please check your text and try again.",
      "is_error": true
    }
  ]
}
```

A `tool_result` with `"is_error": true` covers this no-match case of the `str_replace` command in the Claude API's text editor tool, `str_replace_based_edit_tool`.